An unanswered `server_tool_use` block needs a tool definition to run against, and that explains the main rule for resuming `pause_turn` with the Claude API's beta advisor tool. When the executor model's call to the advisor model is still pending, add the assistant message to `messages` exactly as received and send again with the same tool and the `advisor-tool-2026-03-01` header, adding neither a user message nor a `tool_result`. (Resumable Messages, in beta, uses a resumption token for this.) A resume request that leaves the advisor tool out gets a 400 `invalid_request_error`.